The `triage-nda` skill in the Legal plugin of Anthropic's knowledge-work-plugins repository takes a standard position on an overbroad definition of confidential information in a non-disclosure agreement. The definition should be limited to non-public information disclosed in connection with the stated purpose, with clear exclusions. Its redline, meaning the proposed edit, narrows the definition to information marked or identified as confidential, or that a reasonable person would understand to be confidential given the nature of the information and the circumstances of disclosure. The skill assists with legal workflows and does not provide legal advice.